# Review comments on a pull request that bumps the executor only

A Python service on the Claude API uses the advisor tool, a beta feature in which the executor model gets advice from a second model. The pull request changes one of its two model constants:

```python
executor_model = "claude-fable-5-2"  # was "claude-fable-5-1"
advisor_model = "claude-fable-5-1"   # used as `model` in the advisor tool definition
```

**Comment 1: the executor ID is right.** `claude-fable-5-2` is valid on all platforms except Amazon Bedrock. A Bedrock deployment would instead send an inference profile ID such as `global.anthropic.claude-fable-5-2` to `bedrock-runtime`, the sole endpoint serving the model there.

**Comment 2 (blocking): the pairing is invalid.** An advisor can't be less capable than its executor. For a Claude Fable 5.2 or Claude Mythos 5.2 executor, any advisor other than those same two models yields a 400 `invalid_request_error`, and that includes Claude Fable 5.1 and Claude Mythos 5.1.

```python
executor_model = "claude-fable-5-2"
advisor_model = "claude-fable-5-2"   # or "claude-mythos-5-2"
```

Claude Managed Agents agents that have an advisor need the same paired update.

**Comment 3 (blocking): don't apply this to live conversations.** The advisor's `model` sits inside `tools`, so changing it counts as a mid-conversation edit. Sending earlier thinking blocks afterward fails the prefix check with a 400 error, unless `prefix_mismatch_behavior` is `"drop_block"`. Apply the new value when a conversation starts.

**Comment 4: check the code that logs advice.** Advice from a Claude Fable 5.2 advisor arrives encrypted, which affects anything that reads the advice text.

**Comment 5: a smaller change is possible.** All executor models accept `claude-fable-5-2` as an advisor, so the team could upgrade the advisor alone and leave the executor on its current model.